A junior lawyer drafting her first memo on two similar brand names needs the right case to cite and the number of factors to walk through. The `/ip-legal:clearance` trademark skill in Anthropic's claude-for-legal repository says the relevant circuit's test determines the likelihood-of-confusion factors, and it has Claude cite the test that applies:

- TTAB and Federal Circuit: *In re E. I. du Pont de Nemours & Co.*, 476 F.2d 1357 (C.C.P.A. 1973), with 13 factors.
- Second Circuit: *Polaroid Corp. v. Polarad Electronics Corp.*, 287 F.2d 492 (2d Cir. 1961), with 8 factors.
- Ninth Circuit: *AMF Inc. v. Sleekcraft Boats*, 599 F.2d 341 (9th Cir. 1979), with 8 factors.

Claude notes its pick in the output and produces a flag for each factor instead of a verdict.